**A timeline of the 2025 estimated tax year in tax-season-organizer**

The tax-season-organizer skill in Anthropic's Small Business plugin lists four estimated tax payments for the 2025 tax year.

- **January 1, 2025:** the count of year-to-date (YTD) net profit begins.
- **April 15, 2025:** Q1 payment due, covering Jan 1–Mar 31.
- **June 16, 2025:** Q2 payment due, covering Apr 1–May 31.
- **September 15, 2025:** Q3 payment due, covering Jun 1–Aug 31.
- **January 15, 2026:** Q4 payment due, covering Sep 1–Dec 31.

These dates move by a day or two from year to year around weekends and holidays, so another year's dates need to be confirmed afresh.

Partway through the year, the books hold only YTD net profit, a fact that runs through the last completed quarter. The tax math needs a full year, since self-employment (SE) tax, the bracket and the wage base all apply to twelve months of income. The skill therefore projects annualized net profit with `annualized_net = YTD_net ÷ months_elapsed × 12`, computes SE tax and federal income tax on it, and splits the annual liability across quarters.

Mixing up the two profit figures is, the skill warns, the easiest way to give an owner a wrong number. Claude is told to show both with labels, as in this mid-year illustration:

```
YTD net profit (Jan 1 – Jun 30):   USD 64,000   actual, from the books
Annualized net profit:            USD 128,000   projected, YTD ÷ 6 months × 12
```

The projection is only an estimate, and it presumes that later months resemble earlier ones. That is wrong for a seasonal business. Claude should ask once whether the year runs evenly. If it does not, the owner's own sense of the full year is used, labeled "owner estimate, not projected from YTD."